**I'd like to reword a clunky paragraph in one of MCP's governance docs. It's only a sentence or two, so that counts as a minor edit, right?**

What decides it is the effect on meaning. The Model Context Protocol (MCP) Governance Working Group sorts revisions into editorial and substantive, and it keeps the editorial category narrow on purpose. Fixing a typo, clarifying text, repairing a broken link, or rewording without changing what the text means is editorial. As soon as an edit alters the meaning, scope or applicability of an existing rule, it is substantive. If your smoother paragraph says the same thing as before, the group's Leads can land it autonomously with a documented rationale. If it changes who or what the rule covers, it is substantive even at one sentence long.